**Q: "Access denied" in Claude for Word. My token must have expired, so do I ask for a new one?**

An expired token produces a 401. In the Claude for M365 add-ins, 403 Forbidden or "Access denied" means the token is valid but lacks the right permissions. What to check depends on how your organization connects:

* **Amazon Bedrock**: the IAM role needs `bedrock:InvokeModel` permissions.
* **Google Cloud Vertex AI**: your Google account needs the Vertex AI User role on the project.
* **LLM gateway**: ask your IT admin about the token's scope, including which models it may call.

In Outlook, if these checks don't explain it, also confirm the model: Outlook needs Claude Opus 4.7 or later, or Claude Sonnet 5 or later.